A developer adding async tools to a Claude Managed Agents client might look for a header with "async" in its name. None is listed. The feature, which is in beta and keeps an agent responsive while its built-in, MCP, and custom tools run, requires just one beta header. That header carries the name of the product rather than the feature: `managed-agents-2026-04-01`.